Use cases in a Vaadin Flow (Java) application can be checked from end to end without a browser and without a server, by tests that run inside the JVM. Tests of this kind are called browserless tests. Within Vaadin Skills, a Claude marketplace plugin, the skill that writes them is `vaadin-browserless-testing`.